**HKLM and HKCU policies for Claude Desktop on Windows**

HKLM and HKCU are the two levels at which Team and Enterprise administrators can configure Claude Desktop on Windows, using Group Policy or Intune policies. HKLM is machine-wide and is the recommended level, while HKCU is per-user. If both are configured, machine-level settings take priority. The rule is broad: while `HKEY_LOCAL_MACHINE\SOFTWARE\Policies\Claude` holds any value, Claude Desktop doesn't read `HKEY_CURRENT_USER\SOFTWARE\Policies\Claude`.